**Q: New to this. My team keeps its MCP servers in a `.mcp.json` file in the repo. Can I count on them when I run Claude Code in the cloud?**

Usually you can. The `.mcp.json` file is part of the repository clone that a Claude Code cloud session starts from, and Claude Code finds it from the session's working directory. The servers load as long as the session started with a single repository and you haven't added another one since.

There are exceptions where the servers aren't loaded this way: Claude Tag sessions, and the sessions that pick up less repository configuration, which are cloud threads in a project, PR Steward sessions, and Approvals classifier runs.